A tooling engineer keeps a table that links support tickets to Claude Code conversations. Today she starts each conversation first and hunts for its identifier afterward to fill in the row. She would prefer to pick the identifier herself before launch.

The Claude Code CLI flag `--session-id` lets her do that, since it makes the conversation use a specific session ID that she supplies. The value must be a valid UUID, so a ticket label such as `ticket-42` doesn't qualify. Her script generates a UUID, stores it beside the ticket, and passes it in:

```bash
claude --session-id "550e8400-e29b-41d4-a716-446655440000"
```

Because `--resume` (short form `-r`) accepts a session ID, the stored value gets her back into the conversation later:

```bash
claude -r "550e8400-e29b-41d4-a716-446655440000" "Finish this PR"
```